A team admin approves a build request on GitHub and nothing happens right away. He wants to know what picks up the request, and how to halt the agent later.

The archived riv2025-long-horizon-coding-agent-demo repository has 5 GitHub Actions workflows, and three of them control agent sessions. `issue-poller.yml` runs on a cron schedule every 5 minutes, which accounts for the delay. It polls for approved issues (an admin approves with a rocket reaction), detects stale sessions and triggers `agent-builder.yml`.

That second workflow runs on `workflow_dispatch`. It checks approval, acquires a lock and invokes a session on AWS Bedrock AgentCore, the agent's container runtime, via `invoke_agent.py`. To halt a build, he closes the issue: `stop-agent-on-close.yml` fires when an issue is closed and stops the running AgentCore session.